# Worked example: from notes to a tested theme

This hypothetical case follows the method of the synthesize-research skill in Anthropic's product-management plugin. A product manager has interview notes about a reporting tool and invokes the skill with a research topic as its argument:

```
/synthesize-research $ARGUMENTS
```

**Affinity mapping.** The skill describes this as a collaborative, five-step method for grouping observations. One participant said both that exports are slow and that filters are confusing. Each note holds one observation, so this becomes two notes. The notes are then clustered by similarity, with no categories fixed beforehand. A note about copying figures by hand first lands among the filter notes and later moves to the export notes, which the skill encourages because the first grouping is rarely the best. Each cluster gets a descriptive label, such as "slow exports." Where a pattern links clusters, they are arranged into a higher-level group, and themes are identified from the clusters and their relationships.

**Gauging intensity.** To judge how much exports matter to a participant, the skill offers four signals. Emotional language could be frustration, excitement or resignation. Frequency is how often they hit the issue. Workaround effort is how much work they put into getting around it, here the hand copying. Impact is the consequence when things go wrong.

**Triangulating.** Triangulation strengthens a finding by combining multiple data sources, and the skill names three kinds. Methodological triangulation puts the same question to different methods, so the export theme would be examined through interviews, a survey and analytics. Source triangulation keeps the method and changes the participants or segments, for instance by interviewing another user segment. Temporal triangulation checks the same observation at different points in time.